A pharmacologist keeps a sticky note on his monitor reminding him to ask Claude for his weekly news report, and he still forgets. His saved skill needs a schedule, which is one way to turn it into an agent, an AI that works toward a goal on its own. The Claude Academy course AI Fluency for Scientists (beta) offers this prompt for the same chat:

```
I want this to run every Monday at 9 a.m. We will need to figure out the best way for me to receive these news briefings. Give me your top three recommendations and what, if true, would make each recommendation the best one. Then go ahead and build the agent.
```

He talks it through with Claude until everything is set up. Scheduling depends on the plan: if his can't schedule work, he triggers the skill himself each Monday.